If per-user extension attributes vanish from the Claude for M365 add-in, or a bootstrap endpoint starts receiving tokens with a new audience, check whether the manifest now names your own Entra application. With that change all Microsoft Entra sign-ins go through your application. Attributes set up for Anthropic's application are no longer delivered and belong on yours instead. The token's audience turns into your application ID, unless `entra_scope` is present, in which case it is the API named there. The manifest key behind this switch is `graph_client_id`.